**Worked Example: A Performance Review Command for Claude Code**

Anthropic's CLAUDE.md guide of November 25, 2025 lists three techniques beyond configuring the CLAUDE.md project file: keeping context fresh with `/clear`, using subagents for distinct phases of work, and creating custom slash commands. This example covers the third, for a developer who keeps retyping "analyze this for performance problems."

A custom slash command is a prompt stored as a markdown file in `.claude/commands/`. The file name becomes the command, so `performance-optimization.md` is available as `/performance-optimization` in any conversation. The guide's sample file begins as follows and continues with further review areas:

```markdown
# Performance Optimization

Analyze the provided code for performance bottlenecks and optimization opportunities. Conduct a thorough review covering:

## Areas to Analyze

### Database & Data Access
- N+1 query problems and missing eager loading
- Lack of database indexes on frequently queried columns
- Inefficient joins or subqueries
- Missing pagination on large result sets
- Absence of query result caching
- Connection pooling issues

### Algorithm Efficiency
- Time complexity issues (O(n²) or worse when better exists)
- Nested loops that could be optimized
- Redundant calculations or repeated work
- Inefficient data structure choices
- Missing memoization or dynamic programming opportunities
```

Once the prompt is saved, the developer no longer has to remember the exact phrasing that gets good results. To point the command at something specific, the file can include argument placeholders. Claude Code supports `$ARGUMENTS` as well as numbered placeholders like `$1` and `$2`, which let the user pass particular files or parameters. The guide's sample ends by placing `$ARGUMENTS` under a "Code to review:" label.